**Recipe: on-brand slides from a spreadsheet with Agent Skills (Claude API, Python SDK)**

*Makes:* a deck that follows your company's formatting rules. Agent Skills are folders of instructions, scripts and resources that extend Claude. Brand formatting on documents is a standard organizational use for them, alongside template-based notes and reports and in-house analytical procedures.

*Ingredients:* a local folder holding `SKILL.md` with your brand rules, the Anthropic Skills `xlsx` (Excel) and `pptx` (PowerPoint), and the code execution tool, which all Skills require.

*Step 1: upload the folder.* The create response carries the new Skill's ID, which looks like `skill_01AbCdEfGhIjKlMnOpQrStUv`.

```python
import anthropic
from anthropic.lib import files_from_dir

client = anthropic.Anthropic()

brand_skill = client.skills.create(
    files=files_from_dir("/path/to/brand_skill"),
)
```

*Step 2: list it in the request.* The returned ID becomes the `skill_id` of a `"type": "custom"` entry. The pre-built Skills go in the same list with `"type": "anthropic"` and their short IDs.

```python
response = client.messages.create(
    model="claude-opus-5-6",
    max_tokens=4096,
    container={
        "skills": [
            {"type": "anthropic", "skill_id": "xlsx", "version": "latest"},
            {"type": "anthropic", "skill_id": "pptx", "version": "latest"},
            {"type": "custom", "skill_id": brand_skill.id, "version": "latest"},
        ]
    },
    messages=[
        {"role": "user", "content": "Analyze sales data and create a presentation"}
    ],
    tools=[{"type": "code_execution_20250825", "name": "code_execution"}],
)
```

*Scaling the recipe:* the three Skills compose, so analysis, slide building and brand rules can all contribute to one workflow. A single Messages API request accepts as many as 20 Skills. Leave out any that the task won't use, because unused Skills affect performance.

*Substitution:* swap the brand Skill for a custom DCF (discounted cash flow) analysis Skill and keep `xlsx`, and the same request shape builds a financial model.